When a Zoom App that was working stops, the Zoom plugin for Claude directs the developer to the addresses saved in the Zoom Marketplace. The home page, the redirect URLs and any other entry that refers to the app's tunnel domain all need the current address, not just one of them. The cause listed for this symptom is that the tunnel URL from ngrok, cloudflared or a similar tool has changed.